**Q: I sent `model="claude-opus-5-6"` as a string when creating an agent in Claude Managed Agents, and an object came back, along with fields I never set. Is something wrong?**

That's expected. In Claude Managed Agents (beta), the create response echoes your configuration and fills in defaults for any `model` fields you left out. For `claude-opus-5-6` passed as a string, `model` comes back like this:

```json
{"id": "claude-opus-5-6", "effort": {"type": "medium"}, "speed": "standard"}
```

The response also adds fields of its own: the agent's `id` (such as `agent_01HqR2k7vXbZ9mNpL3wYcT8f`), a `type` of `"agent"`, a `version`, and the timestamps `created_at`, `updated_at` and `archived_at`. On a newly created agent, `version` is 1 and `archived_at` is `null`.